**Claude Code settings: the three ways to change one**

Claude Code settings are JSON keys that control how Claude Code behaves, such as which model it starts with and what it can run without asking. A setting can be changed in three ways. The `/config` menu, part of the terminal interface, changes a short list of personal options and saves them. Editing a settings file, such as `~/.claude/settings.json`, lets you add or change a key directly. The command line sets a value for one session only, at the moment you start `claude`, without saving it.